# Why a new EFS workspace starts with test traffic only

Enterprise Frontier Safeguards (EFS) is a beta feature that you turn on per workspace. On Claude Models on Google Cloud (Anthropic managed), setup has three parts: adding cloud resources, turning on EFS for a workspace, and checking the setup. The third part comes before any real traffic and consists of three actions. You send test requests to the EFS workspace, you confirm that objects show up in your Google Cloud Storage bucket, and you check the workspace's storage setting on the Workspaces page of the Claude Console.

The check exists because saving a bucket selection and that selection taking effect are two separate moments. Between them, Sealed Safety Data, one of the kinds of data that EFS writes to the storage you select, might be stored in Anthropic-managed storage instead of your bucket. A Legacy Zero Data Retention (ZDR) arrangement doesn't prevent this. Organizations with Legacy ZDR are exposed to the same gap.

Two rules follow from that gap. The first concerns content: while the bucket selection is still pending, the workspace should receive only test requests, and those requests should contain no sensitive data.

The second concerns timing. The signal to watch for is the first new object under `safeguards-data/slab/` in your organization's folder of the bucket. The test-only period continues for 10 minutes after that object arrives, and your real traffic stays on the workspaces you already have until those 10 minutes are over. The clock starts at the object's arrival, so a workspace saved long ago with no new object under that path has not finished its waiting period.